A university's help-desk bot has its own workspace, and the admin panel shows just one row of limits for it. The maintainer fears the other models are uncapped.

They inherit instead. By default, the workspace list endpoint of Claude Platform's Rate Limits API returns only overrides, the values set specifically for that workspace. A missing group has no override and takes the organization-level limit. Inherited values are visible by querying the organization endpoint or by passing `include_inherited=true`, as in this Python SDK call made with Admin API credentials:

```python
client = anthropic.Anthropic()

rate_limits = client.organization.workspaces.rate_limits.list(
    "wrkspc_01JwQvzr7rXLA5AGx3HKfFUJ",
    include_inherited=True,
)
```

With that parameter on, absence means something different. A group is then missing only when it doesn't apply to the workspace or when the organization has no limit set for it.